**Q: I'm new to the Zoom Video SDK for Web. I figured I could grab the chat object at page load, before the user enters the session, and keep it around. That's fine, right?**

No, the order has to be the other way around. The chat guide in the partner-built Zoom plugin (anthropics/knowledge-work-plugins) lists this as its first key point: `client.getChatClient()` only works after `join()`. The ChatClient is the object that sends messages, lists receivers and reads chat history, and it must be obtained once the user has joined the session. Move the call so that it runs after joining:

```javascript
// Get chat client after joining session
const chatClient = client.getChatClient();
await chatClient.sendToAll('Hello everyone!');
```